**Q: My understanding is that Claude should document where a typed-in number came from right when it enters it, not in a cleanup pass at the end. Is that how the dcf-model skill works?**

That's correct. Anthropic's dcf-model skill, in the financial-services repository, tells Claude to add a cell comment as each hardcoded value is created in a discounted cash flow model. It lists these as wrong: creating hardcoded inputs without comments, thinking "I'll add them later", writing "TODO: add source", and leaving blue inputs (hardcoded values, shown in blue font) without documentation. Four reasons are given. Nobody can verify where uncommented data came from, the model fails the requirements of the xlsx skill (which dcf-model uses for spreadsheet operations), it is not audit-ready, and fixing it later wastes time.